A product manager at a children's learning company had to compare several AI models and could not settle on which criteria mattered for a classroom. She found a short list in Anthropic's ClassDojo case study. ClassDojo, an education company whose app serves teachers, kids and families, evaluated multiple AI models before selecting Claude, and three factors set Claude apart for educational applications: tone, accuracy and safety. ClassDojo's leaders explained each one. Tone meant warm responses that match how teachers and families talk. Accuracy meant no hallucinations or factually wrong output, with math singled out. Safety meant staying within age-appropriate guardrails, given ClassDojo's responsibility to protect children's data. The product manager borrowed the three headings for her own scoring sheet, treating them as ClassDojo's criteria.